**The connector tool call as proof**

A connector tool call, in which Claude uses a tool on your MCP server through its custom connector in claude.ai, is the deciding test for a Claude Enterprise MCP tunnel. Nothing else establishes that the tunnel domain and the certificate are both correct. The earlier checks on a Kubernetes install cover less ground. Gateway pods at `2/2` are Ready, and `relay authenticated` in the tunnel client's log means that Anthropic accepted the connect token, but neither result says anything about the domain or the certificate.